**A note to the engineer taking over our Claude account**

Welcome to the team. We use Claude Models on Google Cloud (Anthropic managed), which is the Claude API run by Anthropic and reached through our Google Cloud project. Here is what I wish I had known on my first day.

Don't go looking for a key. This offering supports no API keys at all, and that includes Admin API keys. Every call authenticates with Google Cloud credentials. The Admin API still works for managing workspaces, and you can manage them in the Claude Console too. Only the credential differs.

Some calls use a different address from the one that includes a workspace. The workspace endpoints, the rate limit endpoints, and the Activity Feed all go to the base URL without the workspace.

For limits, you have two tools. The Rate Limits API lets code read our rate limits. Spend limits, for the organization and for individual workspaces, are available in the Claude Console. If a product team wants usage tied to its end customers, user profiles for end-customer attribution are supported as well.

Check one setting before anything else. Open the Claude Console, go to `platform.claude.com/data-controls/compliance`, and look at the **Compliance API** toggle. Activity events are recorded only while it is on. Whatever happens while the Compliance API is off goes unrecorded, and turning it on afterward won't bring those events back. The Activity Feed, which you read through the API, will have a hole for that period.